**Which managed keys stop a plugin from settling an unnamed ask**

Setting `sandbox`, `autoMode`, `disableAutoMode`, `isolatePeerMachines`, `allowManagedPermissionRulesOnly`, `hooks.PermissionRequest`, the `allowModsToOverrideDenyRules` option or any key under `permissions` in Claude Code's managed settings counts as setting permission policy, regardless of the value given. Once one is present, a person's installed plugin can no longer answer allow over the plain prompt, the ask that names nothing and has no host answering it. An administrator who sets `allowModsToOverrideDenyRules` to `true` nevertheless removes that protection. The sec-default mod applies this rule on `tool.check`.